**Q: Why does my Slides deck export list a bunch of app files under `omitted_files`?**

Those are likely the shared files of an Artifact type. Some Artifacts are made from a type, which is itself an Artifact and holds files shared by everything made from it, such as the app that displays every Slides deck.

In a ZIP archive of a version's files from the Compliance API's Download Code Artifact Content endpoint, the shared files can be left out when an organization other than the Artifact's owns the type, as Anthropic does for its built-in types. They can also be left out when the type has access rules that the API does not recognize. Any other file that the version points to in another Artifact can be omitted as well. Each `omitted_files` entry in `files.json` has `original_path`, `sha256`, `size_bytes` and `mime_type`.